**`/reload-skills` and `reloadSkills: true`**

`/reload-skills` is a command added in Claude Code 2.1.152 (May 27, 2026) that re-scanned skill directories without restarting the session. The release gave hooks a counterpart: a `SessionStart` hook could return `reloadSkills: true` to trigger a re-scan of skill directories, which made skills installed by that hook available in the same session.